**What is behind the "Your context window is full" card?**

*One of our users was deep into a long chat in Claude Desktop on third-party (3P), through our LLM gateway, and got a card saying `Your context window is full`. Does that just mean the chat got too long?*

Length is only part of it. The card appears when Claude Code reports `Prompt is too long · automatic compaction failed: …`. Compacting is how a session shortens a conversation: it sends a request to summarize it. Here the session tried to compact, and that summary request failed. In the Claude tab, the card adds the text `Couldn’t compact this conversation to free up space. Try again, or start a new session.` The thing to investigate is the failed summary request, so have your gateway's logs at hand.